An engineering manager has a team member who wants to send a bug fix to the Anthropic SDK for Ruby. Before approving the time, he wants to know under what terms the contributed code would be made available.

CONTRIBUTING.md in anthropics/anthropic-sdk-ruby states the terms: by contributing to the repository, a contributor agrees that the contributions are licensed under the Apache License, Version 2.0. The text is in the repository's `LICENSE` file.

This matches the license of the project itself. The README adds one piece of history: versions released before the change from the MIT License, and third-party contributions merged before that change, remain under the MIT License, found in `LICENSE-MIT`. The team member's new fix would fall under the Apache License, Version 2.0.